Disabling a piece of Claude Code's built-in context from the Claude Agent SDK takes either a settings key or an environment variable, and each has its own route. A settings key, in TypeScript or Python, is passed in the `settings` option. An environment variable is passed in the `env` option. TypeScript users who pass only the new variable lose the inherited environment, because `env` replaces it; spreading `process.env` first keeps it:

```typescript
env: { ...process.env, CLAUDE_CODE_DISABLE_ATTACHMENTS: "1" }
```